**Somebody on my team put just "opus" as the model for a Claude Tag channel. Surely that's invalid?**

It's accepted. The `model` setting in the Claude Tag API takes either a model ID or a model line, and `opus` is a model line:

```json
{
  "settings": {
    "model": "opus"
  }
}
```

Either form has to be something your organization can use with Claude Tag. The value is the default model for new sessions and for sessions already running.

Don't treat a response as proof that the model is still valid. The API checks it only at the time you write it, and if the model changes afterward, responses go on returning what was stored. The API is in beta, for Claude Enterprise organizations only.